**If I turn on screen reader mode in Claude Code, does the terminal keep its usual layout, or does the output look different?**

The output looks different. In screen reader mode, the Claude Code terminal shows plain labeled lines. The interface is rendered as plain text, and the purpose is to let screen reader users follow what Claude is doing without a terminal layout in the way.

Screen reader mode is opt-in. To get the plain labeled lines, run `claude --ax-screen-reader`, set the environment variable `CLAUDE_AX_SCREEN_READER=1`, or add `"axScreenReader": true` to your Claude Code settings.